**Tracing financial data and handling restricted tool results in MCP**

How can a Model Context Protocol (MCP) client follow financial data back to its origin and keep citations intact when it displays that data? And what does a client have to be told when a tool result holds data limited by usage or redistribution restrictions? The first question is called data lineage and citation, the second data handling, and both are in scope for the MCP Financial Services Interest Group (FSIG).